**Payload of `session.thread_created`**

`session.thread_created` appears on the session stream of a Claude Managed Agents (beta) multiagent session whenever a thread, one agent's isolated event stream, is created. Its main fields are:

| Field | Content |
|---|---|
| `session_thread_id` | The new thread's id |
| `agent_name` | The agent running in the thread |
| `workflow_run_id` | The run's id if the thread belongs to a dynamic workflow run, otherwise `null` |

A dynamic workflow run is the feature for work with many pieces, such as hundreds of documents.